**Telling the Agent Proxy where a value is and where it may go**

For every credential value kept on its side, Claude Code's self-hosted Agent Proxy needs an id, a location and a list of permitted hosts. A proxy pod in Kubernetes that mounts its Secret under `/etc/agent-proxy-secrets` gets this description:

```yaml
example-api-token:
  material: file:/etc/agent-proxy-secrets/example-api-token
  allowed_hosts: [api.example.com]
```

The top-level key is the id, the location goes in `material`, and the hosts go in `allowed_hosts`. A Linux VM would use a location such as `file:/etc/agent-proxy/secrets/example-api-token`. The block is an entry in the proxy's secrets file, saved as `secrets.yaml`.